A vendor sells a contract-renewal analyzer that each customer connects to its own cloud account. The analyzer relies on Claude reasoning through dates and clauses before it answers, and the sales team asks which clouds can go on the compatibility sheet.

That reasoning is thinking, and the analyzer reaches it through the Messages API. Thinking through the Messages API is available for all models on seven platforms:

- Claude API
- Claude Platform on AWS
- Claude Models on Google Cloud (Anthropic managed)
- Claude Models on Google Cloud (Google managed)
- Amazon Bedrock
- Amazon Bedrock (bedrock-runtime)
- Microsoft Foundry

All seven can be listed, and the feature's status is stable on each. Thinking is on by default in the Messages API, and where it is off by default the analyzer sets `thinking` to turn it on. The default and accepted values depend on the model that the customer selects.